Layout is the third heading in the quality checklist of the competitive-analysis skill, which Anthropic publishes in the Market Researcher plugin of its financial-services repository. Under it, Claude is to confirm before finishing the deck that titles fit without overflow, that there are no overlapping elements, and that all text sits within its containers with no clipping. The first two points also appear among the rules the skill lists as always applying to its decks.